**Signs of activity during a Claude Code turn**

Claude Code has two interface features that show it is busy: a spinner in the session, and a progress indicator that the terminal draws on its tab or taskbar.

The spinner displays a rotating verb while a turn is in progress. "Accomplishing", "Architecting" and "Baking" are among the built-in ones, and Claude Code uses that list when the `spinnerVerbs` setting is unset. The key is accepted in user, project, local and managed settings files. Its value is an object with two fields: `verbs`, an array of strings, and `mode`. A `mode` of `"append"` adds your words to the built-in set, and `"replace"` shows only your words.

```json
{
  "spinnerVerbs": {
    "mode": "append",
    "verbs": ["Pondering", "Crafting"]
  }
}
```

One case falls back to the defaults: if `mode` is `"replace"` and `verbs` is empty, the built-in verbs remain.

The progress indicator helps when you have moved to another tab or window. While Claude is working, Claude Code reports an in-progress state to the terminal. The Boolean `terminalProgressBarEnabled` controls this reporting. It defaults to `true`, is listed in `/config` as **Terminal progress bar**, and stops the reporting when any settings file sets it to `false`. Claude Code reports the state only in ConEmu, Ghostty 1.2.0 or later, and iTerm2 3.6.6 or later.

The indicator can outlast the turn. It remains visible after the turn ends for as long as background subagents or dynamic workflows are running, and it clears when the session becomes idle.